**Q: Does the `read` tool in Claude Managed Agents pull in anything besides the file requested? And is there a flag to stop it?**

It can. In a Claude Managed Agents (beta) cloud environment, reading a file may also load `CLAUDE.md` and `AGENTS.md` files as instructions. They come from the directory of the file being read and from each parent directory, stopping at the sandbox's working directory.

Those files can reference others with `@` plus a path, like `@docs/setup.md`, and the referenced files load as well, to a depth of five references. A reference may target any location in the sandbox, `@/etc/hosts` included.

There is no dedicated flag; disabling `read` is the only way to switch this off. Handle any repository, package or archive that someone outside your team can write as untrusted input.